An accounting firm's assistant reconciles 900 invoices against bank records, which takes a long time. The developer wants Claude to be able to mention mismatches found so far instead of staying silent until the job ends.

Async tool calls on the Claude API support this with progress updates. An async call keeps working after its first result, and a late result is one that the application sends afterward for the same `tool_use_id`. Giving a late result `"status": "running"` delivers output without ending the call:

```json
{
  "type": "tool_result",
  "tool_use_id": "toolu_01",
  "content": "Job 7: still running, 400 of 900 invoices checked so far. Mismatch on invoice 311",
  "status": "running"
}
```

The `content` should state that the work continues. It repeats the job ID each time, but everything else in it should be new. If invoice 311 went out in this update, the next update leaves it out.